On the morning after a test chat reaches the end of its 60-day limit, helpdesk technician Arjun checks and finds it still there. He begins writing a bug report about the cleanup running late.

The timing alone isn't a fault. His organization is on an Enterprise plan, uses the new unified Claude experience (Chat and Cowork unified), and has a custom data retention period set in Organization settings. Deletion happens after that period ends rather than at an exact moment. Deleted data is removed from Anthropic's back-end systems. Arjun should also confirm his starting date, since the period counts from the most recent activity in the conversation or in any cloud session Claude started from it.

One exception belongs in his notes: as with chat, Anthropic may retain content flagged by its trust and safety systems or as required by law.